A crossword-construction tool runs on Claude Managed Agents (beta, header `anthropic-beta: managed-agents-2026-04-01`). Its developer wants to switch on one multi-agent option, the advisor, and leave the other two off. She assumes that any option she leaves out of the request stays off.

That assumption is wrong for two of the three members of a `multiagent_20261001` config. `workflows` and `subagents` default to enabled, so omitting them from the CreateAgent body leaves them on. `advisor` is the one member that defaults to disabled.

She therefore makes two edits. First, she turns off the members she doesn't want:

```json
"multiagent": {
  "type": "multiagent_20261001",
  "workflows": { "type": "disabled" },
  "subagents": { "type": "disabled" }
}
```

Second, she adds an `advisor` member with `"type": "enabled"` and gives it a `model`, which an enabled advisor requires.